**Removing the old secret too early**

At a game studio, a developer changed the credential behind a job that manages members of the studio's Claude Enterprise organization. He removed the old secret first, pasted in the new one, and then saw `403 Forbidden` with nothing to fall back on.

The job uses an Enterprise Admin API key, a key that manages the organization as far as its scopes allow. When replacing an Admin API key of either kind, Console or Enterprise, deletion is the last step. After creating the new key, switch the program to it and check that its calls succeed. The key goes in the `Authorization` header as `Bearer <credential>`, or in `x-api-key`.

A `403 Forbidden` appears when a key lacks a scope the endpoint needs, and the error message names the scopes that endpoint accepts. Once the calls work, delete the old key.